**Q: I'm building typed models for Claude's text editor results. Which fields go with view, create, and replace, and which can be null?**

Each of the three success shapes inside a Messages API `text_editor_code_execution_tool_result` block has its own fields.

A `text_editor_code_execution_view_result` has `content` (a string), a `file_type` of `"text"`, `"image"`, or `"pdf"`, and three numbers that can be null: `num_lines`, `start_line`, and `total_lines`.

A `text_editor_code_execution_create_result` has one field besides `type`: the boolean `is_file_update`.

A `text_editor_code_execution_str_replace_result` has five fields besides `type`, all nullable: `lines` (an array of strings) and the numbers `new_lines`, `new_start`, `old_lines`, and `old_start`.

Mark those eight fields as nullable in your types. The fourth possible shape is the error object, `text_editor_code_execution_tool_result_error`.